Ten minutes after an operator halted a runaway batch in a greeting card copywriting tool, a fresh batch of helper agents appeared in the same session. The stop command had worked, so why was there new activity?

On self-hosted Claude Managed Agents, dynamic workflows (beta) let an agent write a script that starts many agents as a background workflow run. The server's `sched` command with `end-run <session-id> --all` ends the runs that a session has, but it does not restrict the session's agent, which remains free to launch another. An agent whose multiagent type is `multiagent_20261001` can do so without being asked.

Archiving the session is what prevents a further run. Order matters here: the operator first saves any files still needed from the session, such as finished card drafts, and archives it afterward.